Wei's support-tooling team is split between Lisbon and Singapore, and their director wants the weekly update under three headings: decisions, open items and risks. Earlier summaries arrived at odd hours and in a different shape each week.

A Claude Tag weekly status routine, meaning a digest that Claude posts in the team's channel on a schedule, lets Wei settle these details at setup. With Claude Tag in the channel and the tracker connected, he sends one message that sets three things: the day, the time zone and the sections the team wants. An example: "@Claude, every Thursday, Lisbon time, post a weekly digest with sections for decisions, open items and risks." Afterwards Wei can ask Claude to list the channel's routines and check the scheduled day and time to confirm the time zone.